**Worked example: following one request from Okta to Claude in Python**

Acme's pipeline uses Workload Identity Federation, which exchanges an Okta-issued JSON Web Token (JWT) for a short-lived Anthropic access token. Its `OKTA_ISSUER` variable is `https://acme.okta.com/oauth2/aus1a2b3c4d5e6f7g8h9`.

```python
import os
import httpx2
import anthropic
from anthropic import WorkloadIdentityCredentials


def fetch_okta_token() -> str:
    response = httpx2.post(
        f"{os.environ['OKTA_ISSUER']}/v1/token",
        data={
            "grant_type": "client_credentials",
            "scope": "anthropic.access",
            "client_assertion_type": "urn:ietf:params:oauth:client-assertion-type:jwt-bearer",
            "client_assertion": build_signed_client_assertion(),
        },
    )
    response.raise_for_status()
    return response.json()["access_token"]


client = anthropic.Anthropic(
    credentials=WorkloadIdentityCredentials(
        identity_token_provider=fetch_okta_token,
        federation_rule_id=os.environ["ANTHROPIC_FEDERATION_RULE_ID"],
        organization_id=os.environ["ANTHROPIC_ORGANIZATION_ID"],
        service_account_id=os.environ["ANTHROPIC_SERVICE_ACCOUNT_ID"],
        workspace_id=os.environ.get("ANTHROPIC_WORKSPACE_ID"),
    ),
)

message = client.messages.create(
    model="claude-opus-5-6",
    max_tokens=1024,
    messages=[{"role": "user", "content": "Hello, Claude"}],
)
```

1. `build_signed_client_assertion()` is Acme's own helper. It produces the RFC 7523 assertion, a JWT signed with the private key of the Okta service app.
2. `fetch_okta_token` posts the four form fields to Okta's `/v1/token` endpoint, asking for `anthropic.access`, a scope granted to the app, and returns the `access_token` from the JSON reply.
3. The Anthropic Python SDK receives the function itself through `identity_token_provider`, alongside the federation rule, organization, service account and workspace IDs.
4. A successful exchange with Anthropic yields a second `access_token`. This one begins with `sk-ant-oat01-` and comes with `expires_in`, a lifetime counted in seconds.
5. `client.messages.create` is then an ordinary Claude API call.

Step 4 depends on the federation issuer that Acme registered with Anthropic. Its `issuer_url` has to carry the `/oauth2/<auth-server-id>` path, here `/oauth2/aus1a2b3c4d5e6f7g8h9`. A mismatch in that URL is the Okta-side mistake that most often breaks an exchange, and the Okta org authorization server cannot stand in for a custom one.